Priya has inherited a desktop Mac app that lets tutors run live video lessons, and the bug tracker is a pile of vague complaints. She wants a way to sort them before she starts digging.

Anthropic's knowledge-work-plugins repository on GitHub holds a Zoom plugin under `partner-built/zoom-plugin`, a Claude plugin for planning, building and debugging Zoom integrations. Among its files is a macOS troubleshooting guide for the Zoom Video SDK, at `skills/video-sdk/macos/troubleshooting/common-issues.md`. The guide groups common problems under four headings:

1. Session join fails
2. Camera/mic/share unavailable
3. Render or participant state mismatch
4. Framework/load issues

Each heading carries two short checks. Priya can file each ticket under one of the four and begin with the checks listed there, such as token expiration for join failures or Xcode embed/sign settings for load failures.